**Low and high detectability compared**

Detectability is the subject of Screen 5 in `/ip-legal:invention-intake`, the skill in the ip-legal plugin (Anthropic's claude-for-legal repository) that triages invention disclosures. The question is whether the owner could tell if a competitor infringed. According to the skill, an invention practiced in secret may be better protected as a trade secret than as a patent, because publishing a patent on something undetectable hands it to competitors in return for an asset that can never be enforced.

| 🔴 Low detectability | ✓ High detectability |
|---|---|
| Server-side algorithm with no observable output pattern | Published API, SDK or protocol, visible in network traffic or integration docs |
| Internal manufacturing process, for example a novel etch step in a semiconductor process | Physical mechanism in a distributed product, which can be reverse-engineered |
| Data-pipeline or analytics methodology that happens inside a competitor's infrastructure | Compiled code with distinctive signatures in a distributed binary |
| Training data composition or training technique for an ML model, visible only through fine-grained probing, if at all | Consumer product in which the invention is visible |

The two columns differ in where the invention operates. Items on the left run on servers, in factories or during model training, where an outsider cannot watch them. Items on the right leave the company as products, binaries, traffic or documentation that can be examined.

A 🔴 on this screen sends the invention to a patent-vs-trade-secret decision. As the skill puts it, the question is not "is this patentable" but "should we patent it if we could." Claude routes the matter to whoever owns trade-secret classification decisions in the practice profile, which is the configuration file that records the team's filing strategy and approval chain.